**Briefing for skill authors: delivering pages in the small-business plugin**

*Scope.* This briefing covers what Anthropic's small-business plugin expects of a skill that produces an HTML page (an artifact). The rules come from `small-business/shared/artifact-style.md` in the knowledge-work-plugins repository.

*What goes in SKILL.md.* Very little. The house style must not make SKILL.md files grow. A skill's delivery step is a single line, with the specific components named:

> "Render the result using the house artifact style (`../../shared/artifact-style.md`),"

All of the CSS and component detail stays in that one shared file.

*What the page looks like.* It uses the shared tokens, the named style variables that every artifact draws on. A skill does not get a palette of its own, because a one-off look would defeat the purpose of having a house style. Nor does it get a hero, an illustration or marketing copy. The file's reasoning is that these pages are operating tools rather than pitches.

*Where to copy structure from.* `reference/artifact-example.html`, in the `shared` directory, is a full working page with every component in use. One caveat applies. The example carries its own doctype/head/body skeleton so that a browser can open it as a standalone file. Some publishing surfaces, the Artifact tool among them, wrap content in a skeleton of their own. In that case only the styles and the body content are copied, never the doctype, html, head or body tags.

*How it is handed over.* Once. The skill publishes the artifact and does not also offer the same content as a downloadable .html file. The file puts it as "One page, one deliverable."